**Q: Sandboxing is on in Claude Code, and when Claude pipes text to `pbcopy` my clipboard doesn't change. Adding `pbcopy *` to `excludedCommands` should fix that, right?**

It won't by itself. With sandboxing enabled, clipboard utilities such as `pbcopy`, `xclip`, and `wl-copy` can fail to reach the system clipboard from inside a sandboxed Bash command, so your clipboard keeps its old contents.

When Claude pipes text into one of these tools, listing `pbcopy *`, `wl-copy *`, or `xclip *` in `excludedCommands` doesn't on its own take that call out of the sandbox. Ask Claude to print the content in its response and run `/copy` instead. That command writes to the clipboard from the Claude Code process, so sandboxing doesn't block it.